The README of the Autonomous Coding Agent Demo in Anthropic's claude-quickstarts repository carries the warning "This demo takes a long time to run!" The first session, in which the agent generates 200 test cases, takes several minutes and may appear to hang, which the README describes as normal. Each subsequent coding iteration can take 5-15 minutes depending on complexity. Building all 200 features typically requires many hours of total runtime across multiple sessions.